Agentic cyber defense systems, as described in Anthropic's 2026 Agentic Coding Trends Report, are automated agentic systems that enable security responses at machine speed. The report predicts their rise. They automate detection and response so that defense can match the pace of autonomous threats. The prediction is the third one listed under Trend 8, which covers defensive and offensive security uses of agentic coding.